**Avoiding a hand-written tool loop when an agent searches code**

A developer who builds a code-searching agent directly on the Messages API has two things to write: custom tools for file access, and a loop that keeps going while the model asks for tools.

```python
while stop_reason == "tool_use":
    ...
```

Both pieces disappear with the Claude Agent SDK, where Claude Code explores, reads and reasons by itself using its built-in file tools. The Claude Cookbook vulnerability detection agent, written in Python, takes this route for its bug-finding step, which consists of a single call to the SDK function `query()`.